Rocket Money's team saw its monthly code commits climb from 11 in December 2025 to 128 in July 2026 as it built Rowan, its Claude-based financial agent. That is an 11x increase in seven months. Much of the gain came from widening who writes code: Rowan's product manager made her first commit on March 24 and, within three months, ranked ninth out of 76 PR authors across the entire Rocket Money repository.